**I'm evaluating the Scriptivox plugin for a large back catalogue of podcast transcripts. Which tools does it give Claude for working on transcripts and keeping them organized?**

The Scriptivox plugin's listing in the Claude marketplace names tools, meaning actions that Claude can call, for both jobs. Those for transcripts and subtitles include `get_transcript`, `edit_transcript`, `export_transcript`, `find_in_transcripts` and `edit_subtitles`. Those for organizing include `open_library`, `list_folders`, `move_to_folder`, `list_workspaces`, `move_to_workspace` and `list_tags`. Going by the names, folders and workspaces each have a tool for listing them and a tool for moving items into them, and tags have a listing tool.